`customize.video` holds the video customization settings of `client.init()` in Zoom Meeting SDK Web Component View. It contains `isResizable`, a `viewSizes` object with a `width` and `height` for each of the `default` and `ribbon` views, and `popper.disableDraggable`. The partner-built Zoom plugin's Component View skill gives these example values:

```javascript
await client.init({
  zoomAppRoot: element,
  customize: {
    video: {
      isResizable: true,
      viewSizes: {
        default: { width: 1000, height: 600 },
        ribbon: { width: 300, height: 700 }
      },
      popper: {
        disableDraggable: false
      }
    }
  }
});
```